Listing Claude Code managed settings across role-based access control (RBAC) groups yields summary objects, `anthropic.BetaClaudeCodeRBACGroupManagedSettingsSummary`, inside a `*pagination.PageCursor`. Fetching one group by ID yields another type, `*anthropic.BetaClaudeCodeRBACGroupManagedSettings`. The list request is GET /v1/organizations/claude_code/managed_settings/rbac_groups, and the single-group request appends /{rbac_group_id} to that path. In the Anthropic Go SDK these are the beta methods `RBACGroups.List` and `RBACGroups.Get` under `client.Beta.Organization.ClaudeCode.ManagedSettings`.

```go
// params: anthropic.BetaOrganizationClaudeCodeManagedSettingRBACGroupListParams
page, err := client.Beta.Organization.ClaudeCode.ManagedSettings.RBACGroups.List(ctx, params)

// query: anthropic.BetaOrganizationClaudeCodeManagedSettingRBACGroupGetParams
settings, err := client.Beta.Organization.ClaudeCode.ManagedSettings.RBACGroups.Get(ctx, rbacGroupID, query)
```